**Q: Is there a template for documenting our Claude Enterprise rollout plan? I need something to show stakeholders.**

The Claude Academy course "Deploying Claude Enterprise with Confidence" provides one, called the work-along companion. It's a rollout plan you can download as an editable Word file or a fillable PDF. It has one section per lesson, grouped under the five rollout decisions: Structure & Identity, Access, Governance, Spend, and Visibility. At the end of each lesson you record either your decision or the context you'll take to that decision's owner. You can walk stakeholders through it at kickoff and come back to it as the rollout moves.